**Q: What details do I get per task in `background_tasks_changed`, and can I tell which subagent each one is?**

In the TypeScript Agent SDK, each entry of the `tasks` array on `SDKBackgroundTasksChangedMessage` (Claude Code v2.1.203 or later) looks like this:

```typescript
{
  task_id: string;
  run_id?: string;
  task_type: string;
  subagent_type?: string;
  description: string;
  parent_task_id?: string;
  ambient?: boolean;
}
```

`task_id`, `task_type` and `description` are always present, and the other four are optional. To identify a subagent, read `subagent_type`. It appears on entries whose `task_type` is `"local_agent"`, the task type for subagents, and holds a name such as `general-purpose` or a custom subagent's name. It requires Agent SDK v0.3.293 or later. `run_id` and `parent_task_id` require v0.3.292 or later, and `ambient` requires v0.3.247 or later.